# Retrieval results as input blocks in the beta Messages API

The beta Create a Message endpoint of the Claude API (`POST /v1/messages`) accepts message content as an array of typed blocks. Some of those blocks record what a server-side tool returned. This passage covers the ones for web fetch, web search and tool search.

## Web fetch

A `web_fetch_tool_result` block in a user message must have `content` and `tool_use_id`, and it may also have `cache_control` and `caller`. The `content` field takes one of two shapes. A failed fetch is a `web_fetch_tool_result_error` with an `error_code`. A successful fetch is a `web_fetch_result`, which has its own `content` (a document block, `BetaRequestDocumentBlock`), a `url` giving the address of the fetched content, and optionally `retrieved_at`, an ISO 8601 timestamp of the moment of retrieval. The name `content` therefore appears at two levels: once on the outer block and once inside the result.

## The caller

Both `web_fetch_tool_result` and `web_search_tool_result` take an optional `caller`. It has three variants. `BetaDirectCaller` (`type: "direct"`) marks an invocation directly from the model. `BetaServerToolCaller` (`type: "code_execution_20250825"`, with a `tool_id`) marks an invocation generated by a server-side tool. `BetaServerToolCaller20260120` uses `type: "code_execution_20260120"` and also has a `tool_id`.

## Tool search

A `tool_search_tool_result` block likewise needs `content` and `tool_use_id` and allows `cache_control`. Its success shape is a `tool_search_tool_search_result`, whose `tool_references` array holds tool reference blocks:

```json
{
  "type": "tool_search_tool_result",
  "tool_use_id": "srvtoolu_example1",
  "content": {
    "type": "tool_search_tool_search_result",
    "tool_references": [{"type": "tool_reference", "tool_name": "get_weather"}]
  }
}
```

Its failure shape is a `tool_search_tool_result_error`, with an optional `error_message` and an `error_code` of `invalid_tool_input`, `unavailable`, `too_many_requests` or `execution_time_exceeded`.